When a new credential for a service can't be added in Claude Tag, the obstacle may sit in a different Bundle. One block entry covering that host on port 443, in any Bundle the organization has, is enough to prevent it. Credentials that were already in place are instead governed by the order of precedence that settles competing matches. In the beta Claude Tag API, which serves only Claude Enterprise organizations, the refused request returns `credential_host_restricted`.